Read by itself, a Claude API response that closes with `</report>` yet never opens `<report>` looks like broken XML. The missing beginning is the text that the developer placed in the `Assistant` turn, which Claude continued and did not echo. Putting that text in front of the response restores the whole document. This is how prefilling behaves on the models that support it; on Claude 4.6 and later models and on Claude Mythos Preview, prefilling is not supported at all.